**No error in the logs, no memory in the chat**

Logs for a home-renovation advisor show nothing but successful calls, yet one customer reports that the assistant asked which room they meant after an hour of kitchen planning. The app copies each summary into a fresh message thread on the Claude API without inspecting it.

With threshold compaction (beta, `compact_20260112` edit), the `compaction` block can come back with `content` set to `null`, meaning no summary was written. A thread must not be started from such a block. The API ignores it and returns no error, so the new thread holds none of the conversation. With the `compact-2026-09-04` beta header, the same request returns a 400 error instead.

The fix is to check `content` before the create request. If it is `null`, the app resends the same request, writes its own summary (never while an async tool call is running), or sends the full conversation without `thread`.